**Refusals and new calls on the primary thread**

A refusal is one of the stops that can occur while scripts are open in Claude Managed Agents (beta) with async tools. On the primary thread it makes new calls fail, with no event for them, and this lasts until the agent gives a response that isn't a refusal. Your next message doesn't end the scripts. They stay open, and the agent can read the message before they finish.